**What's available for monitoring Claude Code across an org?**

There are two things to set up or review: monitoring, which for Claude Code uses OpenTelemetry, and an analytics dashboard. If your team asks which telemetry technology Claude Code monitoring is built on, the answer is OpenTelemetry, with the dashboard available alongside it. The Claude Academy AI-native SDLC playbook groups the pair as a single step for platform teams. That step falls late in the playbook's rough rollout order, after enterprise network configuration and before the Compliance API and the security model.